**In one paragraph, what is "server-side fallback" for?**

It deals with refused requests. When the model you asked refuses, the Claude API retries the request on another model and hands you one response, and the whole exchange takes place inside the API call you already made. Your code doesn't send a second request to get that retry. In the Python SDK you opt in on `client.beta.messages.create` with `fallbacks="default"` and `betas=["server-side-fallback-2026-07-01"]`.

The feature is in beta on the Claude API and on Claude Models on Google Cloud (Anthropic managed), for supported models such as `claude-opus-5-6` and `claude-sonnet-5-6`. A retry is not a promise of an answer: a response can still end with the stop reason `refusal`.